**Q: I came across a folder called partner-built/zoom-plugin in Anthropic's knowledge-work-plugins repo. What is it?**

That directory in the anthropics/knowledge-work-plugins GitHub repository holds the Zoom Plugin, a Zoom developer plugin. It is centered on two things: workflows written as `SKILL.md` files, and reference material about Zoom's products. Each workflow lives in its own folder under `skills/`, for example `skills/start/SKILL.md` or `skills/debug-zoom/SKILL.md`. The plugin's README describes it as a Claude plugin for planning, building and debugging Zoom integrations, meant to route a user to the right Zoom references without making them read the whole documentation tree first.